**The point where a Cloud Storage bucket is committed**

Deleting a storage destination stops being possible the first time a workspace takes your Google Cloud Storage bucket into use, and other Anthropic organizations lose the option of using that bucket for customer-owned storage. In Enterprise Frontier Safeguards (EFS, beta), that moment is a Claude Console save or workspace creation with a tested bucket selected, or the first successful Admin API attach of an activated bucket, whose record is named External Storage. Verify beforehand that you are signed in to the intended organization, or that your key or token belongs to it. Further workspaces each need their own selection or attach.